**Which products is Canopy's design modeled on?**

The Canopy build plan, `prompts/canopy/BUILD_PLAN.md` in Anthropic's archived riv2025-long-horizon-coding-agent-demo repository, names six design references for the project management app and gives each one a role. JIRA's information density and workflows are the functional inspiration, while Linear's clean, modern aesthetic is the visual inspiration. Notion's keyboard-first approach guides interaction, and forest/nature color palettes guide color. GitHub Projects is cited for its simplicity, under complexity management, and Figma for its collaboration feel, under team features. Five of the six are software products; the color reference is a type of palette.